An idle session is not proof that the work passed. In Claude Managed Agents (beta), a session running an outcome, meaning a goal graded against a rubric, goes `idle` when the artifact meets the rubric. It also goes `idle` when the rubric fundamentally doesn't fit the task, as when the `description` contradicts the criteria. The Python SDK shows which happened:

```python
session = client.beta.sessions.retrieve(session.id)
for ev in session.outcome_evaluations:
    print(f"{ev.outcome_id}: {ev.result}")
```

The first case is reported as `satisfied`, which is terminal for the outcome, and the mismatch as `failed`. The stream carries these results on `span.outcome_evaluation_end`.